A company onboarding a new team to Claude Platform has invites to handle, members to manage and keys to look after. Doing this by code raises two earlier questions, namely how to authenticate and how to make the calls from an SDK or the CLI. The API responsible is the Admin API, and its guide at `https://platform.claude.com/docs/en/manage-claude/admin-api.md` covers each of these points.